**Sending traffic while ZDR is still being copied**

*Just created our staff org in the Verification Portal for Enterprise Frontier Safeguards. It says ZDR gets copied over. Safe to send test requests to Claude right away?*

Hold off until Legacy zero data retention (Legacy ZDR) is actually on in the new organization. When the portal says it copies ZDR to the internal organization you create for Enterprise Frontier Safeguards (EFS, in beta), any request sent from that organization before Legacy ZDR is on is retained, test requests included.

The wait applies only to the new internal organization. Your other organizations, such as the one carrying your customers' traffic, aren't affected.